More complex matters, client demand for faster turnaround and harder hiring are the three pressures that, in Anthropic's account, have made legal work more demanding. Anthropic holds that AI is now a practical tool able to help with each of them, and that thoughtful adoption today will leave law firms and legal departments better positioned for what follows. This argument, that the profession has reached an inflection point, opens the foreword of the guide "Claude for the legal industry."